A materials scientist's department is retiring a shared drive, and the folder where his analysis projects were kept sits on it. He asks IT whether deleting it will just log him out, the way clearing a browser cache might.

The effect is nearly the opposite. That folder is the data directory of the Claude Science desktop app, which has closed now that Claude Science is in Claude. Wiping the data directory deletes the member's work, their custom connectors along with those connectors' sign-ins, and the keys and tokens saved under **Settings > Credentials**. Because his data directory is separate from the default data folder (`~/.claude-science/`, or `%USERPROFILE%\.claude-science\` on Windows), he stays signed in. He should add his work at claude.ai/move-claude-science before the drive goes away.